Member sign-out on the Admin API (`POST /v1/organizations/users/{user_id}/sign_out`, beta, Claude Enterprise) can be retried safely. A request that finds nothing left to end returns 200 all the same, and a second request ends any session, trusted device, or OAuth token that the person gained after the first. Status 503 means that a service the request needs is temporarily unavailable. Whatever was ended before the failure stays ended, and a repeat of the request ends the rest.